**SSO, audit logs and retention settings in Claude Enterprise**

*Setting up single sign-on for Claude. What role and plan does our IT person need? Same question for audit logs.*

They need to be an Owner or the Primary Owner on a Claude Enterprise plan. Four security and data controls are Enterprise-only: managing SSO (single sign-on) and authentication, requesting audit logs, managing data retention controls and managing feedback settings. Among the built-in roles, all four are open to Owners and the Primary Owner and closed to Users and Admins. Making your IT person an Admin therefore won't be enough for either SSO or audit logs. An existing Owner or the Primary Owner can modify roles and give them the Owner role.